For a ferry operator's timetable agent, the on-call engineer is writing a post-deploy check. Her draft passes as soon as the server process is running, which doesn't show whether the new token settings were picked up.

The change sets up workload authorization grants, a beta feature with which a self-hosted Claude Managed Agents server signs a short-lived JWT for an agent and trades it for an OAuth access token. The operator's final setup step is to restart the servers, and each server must log three things:

1. your `mcp.allowed_hostnames` list
2. `workload authorization grants are signed`
3. `cma-server listening`

Her check should look for all three on every server in the deployment. If `CMA_MCP__ALLOWED_HOSTNAMES` is set, even to an empty value, it overrides the settings file, so it needs the same host changes before the restart.